A toxicologist's conversation about compound dosing is halted midway, and he thinks the stop was a mistake. He wants to tell Anthropic, but first he wants to know what would be sent.

In the Claude Science desktop app, a **Chat paused** card appears when Claude's safeguards pause a chat. Safety feedback is sent only when a member submits it from that card. It consists of the member's optional comment and a copy of the conversation, and members are reminded of this before submission. Known credential formats and email addresses are redacted. The feedback goes to Anthropic for future improvements to its safety systems. It isn't accepted from organizations with HIPAA compliance or customer-managed encryption keys. The standalone app closed on December 16, 2026 (January 8, 2027 for Enterprise), and Claude Science is now in Claude.